**Q: We keep fighting with clients over surprise costs. Does it matter whether an assumption is written into the proposal itself?**

The made-up worked example in the output template for proposal-builder, a skill in Anthropic's Small Business plugin, illustrates that it does. On a job for five rooftop units, the owner's review lists this under "Open assumptions":

```
- Roof access by existing ladder. If a crane is needed, add USD 1,800.
  This one is stated in the proposal, so it's a change order rather than
  an argument.
```

Because the ladder-access assumption appears in the proposal that the customer receives, a later need for a crane is handled as a change order, a priced amendment to the agreed job, instead of an argument with the customer.